When a Claude Agent SDK application needs what a tool returned as structured data, the place to look is the user side of the message stream. The assistant message holds the call as a `tool_use` block, and a user message holds the matching `tool_result` block. Claude Code attaches the tool's structured output to that same user message, in a field named `tool_use_result`. TypeScript code reads it as `message.tool_use_result` and identifies the originating call by the result block's `tool_use_id`.